A utility script entry in an Agent Skill's instructions documents one pre-made script bundled with the Skill. A good entry gives Claude the script's name with a one-line purpose, the exact bash command that runs it, and its output format.

````markdown
**analyze_form.py**: Extract all form fields from PDF

```bash
python scripts/analyze_form.py input.pdf > fields.json
```

Output format:
```json
{
  "field_name": {"type": "text", "x": 100, "y": 200},
  "signature": {"type": "sig", "x": 150, "y": 500}
}
```
````